A freelance developer is building a recording tool for a podcast producer. She has written a class that knows what to do with Zoom video frames, but nothing ever reaches it, because she hasn't told the SDK whose video to send there.

The missing step is a subscription. In the Zoom Video SDK for Windows, each user object offers a raw data pipe, which delivers that user's raw YUV420 frames. The `video-sdk/windows` skill in the partner-built Zoom plugin (anthropics/knowledge-work-plugins) gets the `IZoomVideoSDKRawDataPipe*` with `user->GetVideoPipe()` and calls `subscribe` on it:

```cpp
IZoomVideoSDKRawDataPipe* pipe = user->GetVideoPipe();
VideoRenderer* renderer = new VideoRenderer();
pipe->subscribe(ZoomVideoSDKResolution_720P, renderer);
```

The first argument is the resolution, here 720P. The second is the delegate: `VideoRenderer` is the application's own class implementing `IZoomVideoSDKRawDataPipeDelegate`, whose `onRawDataFrameReceived` method handles each frame. She passes an instance of her own class in that position.